Sofia launched Claude Code with an uninstalled plugin from a local folder, and it worked. She then ran `claude plugin list` in her shell to confirm it, and the plugin was missing from the output.

A plugin loaded with `--plugin-dir` or `--plugin-url` is a session-only plugin: it exists for one session and is never installed. `claude plugin list` shows it only when the same flag comes before the subcommand:

```bash
claude --plugin-dir ./my-plugin plugin list
```

With the flag in that position, the plugin is listed as `<name>@inline`, under a heading that begins `Session-only plugins`. If Sofia checks the list from a script, the `--json` output gives the plugin's `scope` as `session`, which lets her tell it apart from installed plugins.